**`BetaManagedAgentsStartEventPreview`**

`BetaManagedAgentsStartEventPreview` is a union type defined in the Claude Managed Agents beta Sessions API. It has two variants. A value of this type is either a `BetaManagedAgentsAgentMessagePreview` or a `BetaManagedAgentsAgentThinkingPreview`, so code that receives a start event preview has those two object types to handle.

```
BetaManagedAgentsStartEventPreview =
  BetaManagedAgentsAgentMessagePreview
  or BetaManagedAgentsAgentThinkingPreview
```